Wanting room for 64000 output tokens and a single complete message at the end is a solvable combination in the Claude API Rust SDK. The non-streaming route is closed under the default timeout, since `create()` fails before sending whenever `max_tokens` exceeds 21,333. The request goes through `create_stream(params)`, and the pair `accumulate()` and `final_message()` delivers the full message.

```rust
let params = params.max_tokens(64000);
let mut stream = client
    .messages()
    .create_stream(params)
    .accumulate()
    .await?;
let message = stream.final_message().await?;
```